Beatriz automates the monthly retrieval of utility invoices from a supplier's website. Clicking a link might open another page or begin saving a file, and she wants to know which kinds of event the browser can report.

The Claude Messages API defines these as `BrowserStateChange`, a value that is one of four types. One concerns tabs: `BrowserStateChangeTabOpened`. The other three concern downloads: `BrowserStateChangeDownloadStarted`, `BrowserStateChangeDownloadCompleted` and `BrowserStateChangeDownloadFailed`.

For her invoices, the three download types are separate cases, so a started download is a different type from a completed one, and a failure has a type of its own. Code that handles `BrowserStateChange` fully needs four branches, one for each of these type names.